**A VPC Service Controls perimeter blocking Claude's Google request**

A Google API can refuse Claude with a 403 after Claude Tag's federated agent access has successfully exchanged a token, because a VPC Service Controls perimeter stands in the way. The remedy is an ingress rule that covers that API. To confirm that the perimeter is responsible, as opposed to a missing IAM permission or an OAuth scope, read Google's error body, which in this case says `Request is prohibited by organization's policy`.